Aisha administers Slack for a university lab and wants to know which Claude settings her colleagues chose for the grants channel and which ones the channel simply received from above. Her first script treats every non-null value as the channel's own, and it gives wrong answers once she asks for inherited values.

In the Claude Tag beta API, Get Slack Channel (`GET /v1/organizations/claude_tag/slack_channels/{id}`) returns a `sources` object alongside `settings`. It names the settings level that each value comes from, and it does so with or without `include_inherited`. With `include_inherited=true`, `settings` holds what applies in the channel, so an inherited value can be non-null. Aisha therefore rewrites her script to tell the channel's own value from an inherited one by its source, not by whether the value is null.